**Measuring the Distance Between Voyage Embeddings**

A text embedding represents a string as a vector of floating point numbers, and the distance between two such vectors indicates how related the two texts are: smaller distances predict higher relatedness. Anthropic does not offer its own embedding model, and the embeddings guide in the Claude Cookbooks (`third_party/VoyageAI/how_to_create_embeddings.md`) names Voyage AI as Anthropic's preferred provider for text embeddings.

On the question of which distance function to apply, the guide is relaxed. It describes cosine similarity as a popular choice and adds that most distance functions will do fine.

One property of Voyage's output simplifies the calculation. Voyage embeddings are normalized to length 1, and for vectors of that length cosine similarity is essentially the same as the dot product. The guide therefore scores a pair of embedding vectors with a single NumPy call, where `embd1` and `embd2` are the two vectors being compared:

```python
import numpy as np

similarity = np.dot(embd1, embd2)
# Voyage embeddings are normalized to length 1, therefore cosine similarity
# is the same as dot-product.
```

The equivalence depends on the normalization, which the guide states for Voyage embeddings specifically.

Comparing two vectors is a different job from searching a large collection. When the goal is to find the K nearest embedding vectors over a large corpus, meaning the K vectors closest to a given one, the guide recommends using the capabilities built into most vector databases.